`verifyWebhook(req, secret)` is the Node.js helper that the partner-built Zoom plugin's authentication guide, in the anthropics/knowledge-work-plugins repository, uses to check Zoom webhook signatures. It takes the request and the webhook secret, computes an HMAC-SHA256 hex digest with the `crypto` module, and returns whether the computed signature matches the one in the request's header.

```javascript
const crypto = require('crypto');

function verifyWebhook(req, secret) {
  const message = `v0:${req.headers['x-zm-request-timestamp']}:${JSON.stringify(req.body)}`;
  const signature = crypto
    .createHmac('sha256', secret)
    .update(message)
    .digest('hex');
  
  const expected = `v0=${signature}`;
  return req.headers['x-zm-signature'] === expected;
}
```